Late on a Friday, Gustavo's chat tool, written in Rust, starts failing in a way that seems to come from Anthropic's client library. He wants to tell the maintainers, and he also has an unrelated question about contributing. Where does each go?

Both go to the same place. The contributing guide of the Anthropic SDK for Rust says to open an issue on GitHub, in anthropics/anthropic-sdk-rust, for reporting issues and for asking questions.

A bug report has five expected parts. Gustavo should include steps to reproduce the failure, the expected behavior, the actual behavior, environment details, and relevant logs or error messages. In his case, that means writing down the calls that trigger the problem, what he thought would happen, what happened instead, what system he runs on, and the error text that his tool printed.